The `--search` flag of `Examples/ClaudeExample` enables server-side web search for the chat turn that the program streams to the terminal. `ClaudeExample` is a complete, working command-line target in the `anthropics/ClaudeForFoundationModels` repository, home of the beta Swift package Claude for Foundation Models. It can only be run on a macOS 27 host.